`bashCodeExecutionResultBlock()` is the middle link in the chain that leads to generated files in a non-beta Claude API response handled with the Anthropic Java SDK. The steps run in this order, with `r` standing for the tool result from the first step:

```java
block.bashCodeExecutionToolResult()
r.content().bashCodeExecutionResultBlock()
.content()   // each entry has .fileId()
```

Check `block.codeExecutionToolResult()` as well. For Agent Skills, the output is then fetched with `client.files().download(fileId)`.